A backend developer has begun using Claude Code and has a pile of notes she wants it to follow: build commands, a release routine, a preference for short answers. She isn't sure where each one should go.

Anthropic's article "Steering Claude Code: when to use CLAUDE.md, skills, hooks, and subagents," dated June 18, 2026, names seven places: CLAUDE.md files, rules, skills, subagents, hooks, output styles, and appending the system prompt. According to the article, each method controls three things: when an instruction loads into context, whether it persists through long sessions (its compaction behavior, meaning what happens when Claude Code compacts the conversation), and how much authority it carries.

She can sort her notes by asking those three questions of each. Build commands fit a root CLAUDE.md, the release routine fits a skill, and response length fits a system-prompt append.